Deciding whether estimated taxes rest on cash or accrual figures is left for an accountant to confirm when a business keeps accrual books. For that reason Claude is instructed to flag an accrual-basis QuickBooks account in its quarterly output, while cash-basis books are simply used as they are. This handling is laid down in the Connector Query Guide for tax-season-organizer, a skill in Anthropic's small-business plugin.